From 18% to 45%, or 2.5x more, is how far full end-to-end completion of multi-step creative tasks climbed after the agent's model was changed. Users got what they wanted in 82% of tasks, up from 68%, and the agent completed an average of 91% of steps, up from 77%. All three figures come from the first evaluation round that the AI creative platform Magnific ran after moving Magnific Agent to Claude.